"What do I actually type to get this going?" asks a sales enablement manager who has just installed Tribe AI's Brand Voice plugin for Claude Cowork and wants rules drawn from his team's calls. Plain requests are enough. The description of the plugin's guideline-generation skill lists the phrases it is meant to respond to, among them "generate brand guidelines", "create a style guide", "extract brand voice", "create guidelines from calls" and "analyze my sales calls for brand voice".

Two other situations are also meant to start it. One is uploading brand documents, transcripts or meeting recordings for brand analysis. The other is having a discovery report, the structured output of the plugin's discover-brand skill, and wanting to convert it into actionable guidelines. For this manager, "analyze my sales calls for brand voice" matches the skill's wording exactly.